**Decision guide: which Lucid plugin skill fits the request?**

Six skills come with the Lucid plugin for Claude: lucid, lucid-create-flowchart, lucid-diagram-bpmn, lucid-audit-artifacts, find-and-use-lucid-templates and creating-lucid-skills. The questions below sort requests among four of them, going by the plugin's listing in the Claude marketplace.

**Did the user ask for BPMN by name?** An explicit request for BPMN, or a direct invocation of the skill, points to lucid-diagram-bpmn. Working from descriptions or existing models, it creates and edits BPMN 2.0 diagrams in Lucid of the process, collaboration, choreography and conversation types.

**Is the request for audit or compliance documentation?** That is the territory of lucid-audit-artifacts. The diagrams and supporting views it creates are evidence-based, and they can show controls, ownership, network topology, scope boundaries or protected-data flows.

**Does someone want a skill written?** When a person asks to write a Lucid skill, creating-lucid-skills applies. Its output is a reusable workflow skill for Lucidchart or Lucidspark, either newly created or improved. It can work from a task description, an example board or existing instructions.

**Is it another Lucidchart or Lucidspark task?** The skill named lucid is described for such tasks. It is used to search or list documents, to fetch or summarize content, to create or edit diagrams, to export, share or comment, and to work with Lucid IDs and URLs. A request to summarize the document behind a Lucid URL, for instance, matches that description.